Lena is building a booking app for her family's guesthouse and wants to learn from it. Before she turns on a setup that hands some of the coding back to her, she wants to know which parts will land on her desk.

The README of Anthropic's learning-output-style plugin lists six kinds of work for which Claude will ask the user to write code:

- business logic with multiple valid approaches
- error handling strategies
- algorithm implementation choices
- data structure decisions
- user experience decisions
- design patterns and architecture choices

Each involves a decision, which fits the plugin's focus on business logic and design choices where the user's input truly matters. Lena can expect requests in these areas, with Claude instructed to look for opportunities where she can write 5-10 lines of meaningful code.